**The `tools` parameter of the Claude Messages API (beta)**

`tools` is an optional body parameter of `POST /v1/messages`: an array of definitions for tools that the requested model may use. Tools come in two types. With client tools, the response may contain `tool_use` content blocks, the caller runs the tool on the generated input, and the caller optionally sends results back in `tool_result` content blocks. Server tools, such as the web search tool, are different: each one has its own behavior, and the client tool flow does not describe them.